**Lab: write a pre-flight check for MCP server declarations**

In Claude Managed Agents (beta), an agent lists its remote Model Context Protocol (MCP) servers in `mcp_servers`. This lab turns the rules for that array into a Python function that runs before you create the agent. It covers URL-based servers; on Amazon Bedrock, AgentCore Gateways replace server URLs.

A valid entry describes one connection and has three required fields:

```json
{"type": "url", "name": "github", "url": "https://api.githubcopilot.com/mcp/"}
```

No token belongs here, since credentials arrive when a session is created.

```python
def check(mcp_servers, tools):
    assert len(mcp_servers) <= 20
    names = [s["name"] for s in mcp_servers]
    assert len(names) == len(set(names))
    for s in mcp_servers:
        assert s["type"] == "url"
        assert 1 <= len(s["name"]) <= 255
        assert len(s["url"]) <= 2048
    referenced = {t["mcp_server_name"] for t in tools
                  if t["type"] == "mcp_toolset"}
    assert referenced == set(names)
```

The first assertion reflects the cap of 20 servers per agent. The second enforces unique names. Inside the loop, `type` may only be `"url"`, a name runs from 1 to 255 characters, and the endpoint may be at most 2,048 characters long.

The last assertion tests a rule that works in both directions. Every declared server needs an entry in `tools` such as `{"type": "mcp_toolset", "mcp_server_name": "github"}`, and every `mcp_toolset` has to name a declared server. The API rejects a definition that has an unreferenced server or a dangling toolset.

As a final step, rename the server to `gh` without touching `tools` and watch the set comparison fail. Pick names you can recognize, because the same `name` shows up on MCP tool events in the session event stream.